# Comparing coordinates in the browser and computer toolsets of the Claude beta Messages API

Both the browser toolset and the computer toolset in the Claude beta Messages API have tools that work with pixel positions. The browser's `zoom` tool takes a rectangle, while the computer's `cursor_position` and `double_click` tools deal with a single point.

| Tool | Toolset | Input type | Position involved |
|---|---|---|---|
| `zoom` | browser | `BetaBrowserZoomInput` | A region, [x0, y0, x1, y1] |
| `cursor_position` | computer | `BetaComputerCursorPositionInput` | The cursor's current (x, y) |
| `double_click` | computer | `BetaComputerDoubleClickInput` | A given (x, y), or the cursor's position |

The `zoom` tool crops a screenshot to part of the viewport and enlarges it, which helps with small text, buttons and icons. Its `region` array holds exactly four numbers. They are viewport pixels, in the same space that a full screenshot uses.

```json
{ "region": [100, 40, 300, 120] }
```

The `cursor_position` tool gets the pixel coordinate where the cursor currently is. A call appears as a `BetaComputerCursorPositionToolUseBlock`, which carries `type: "tool_use"`, an `id`, an `input`, `name: "cursor_position"` and `toolset_name: "computer"`.

The `double_click` tool double-clicks the left mouse button at a specified (x, y) pixel coordinate. Its `coordinate` can be left out, and the double-click then lands at the current cursor position. By contrast, `region` is not marked optional on `BetaBrowserZoomInput`.